**Questions and answers about the GitKraken plugin for Claude**

*What does the GitKraken plugin actually hook Claude up to?*

The GitKraken plugin, listed in the Claude plugin marketplace, connects Claude to your real Git and project management context. That context covers four kinds of records: commits, branches, pull requests and issues. The connection is not confined to a single project. It spans every repository you work in, so a question about your work can draw on records from several repos at once. Commits and branches come from Git itself, while pull requests and issues cover proposed changes and tracked work items, which is why the plugin is described as covering both Git and project management.

*I've always figured a coding assistant basically looks at whatever file I have open and makes its best guess. Is that still how it goes with this GitKraken thing installed?*

Not according to the plugin's marketplace listing. GitKraken's plugin is meant to replace that guessing. The listing puts it this way: ask the agent about your work, "and it answers from what's actually in your history and your trackers, not what it can guess from the open file." With the plugin in place, Claude can consult your actual Git history and your issue trackers when you ask a question. A question such as "Who last modified this file?" can then be answered from the commit record rather than inferred from the file's contents.

*Our code lives on Bitbucket and our tickets are in Jira. I assume GitKraken's Claude plugin handles that setup, not just GitHub?*

That's correct. The GitKraken plugin for Claude works with five platforms: GitHub, GitLab, Azure DevOps, Bitbucket and Jira. Both parts of your setup are on that list, so the plugin supports Bitbucket, where your repositories are, and Jira, where your tickets are. Teams whose work sits on GitLab or Azure DevOps are covered too. Across these platforms the plugin gives Claude access to commits, branches, pull requests and issues from every repository you work in, so Claude can answer questions about your project from those records.

*How does it get the data to Claude under the hood?*

The GitKraken plugin for Claude is powered by the GitKraken MCP server. An MCP server is the component that exposes an outside system's data for Claude to use, and here it provides access to cross-platform Git data, meaning data from the services the plugin supports: GitHub, GitLab, Azure DevOps, Bitbucket and Jira. Through that server you can do three kinds of things from your conversation with Claude: query the status of a project, review history, and track work items. The plugin's listing notes that you can do all of this without switching tools.

*I'm new to this. Is the GitKraken plugin from some unknown developer, or do the people behind it make other things I might have heard of?*

It comes from the team behind GitKraken Desktop, GitLens and the GitKraken CLI, so if you have used any of those three tools, you know the builders' other work. The plugin's listing in the Claude plugin marketplace describes this team and its tools as "trusted by over 50 million developers." That figure is the listing's own claim, and it refers to the team's products rather than counting users of the Claude plugin. The plugin itself connects Claude to your commits, branches, pull requests and issues through the GitKraken MCP server.

*Okay, GitKraken plugin's installed. Now what do I type?*

Ask Claude ordinary questions about your repositories and project management data. The GitKraken plugin's listing offers five example prompts: "Show me issues assigned to me", "Show me pull requests in progress", "Who last modified this file?", "Summarize recent commits on the main branch" and "What's the status of my open pull requests across all repos?" Together they touch issues, pull requests, file history and commits. The last example shows that a question can span all of your repositories at once, since the plugin connects Claude to every repository you work in.